**Granting a Claude Enterprise member's request for a higher spend limit**

Granting a pending request does two things in one call: the requester gets a per-user limit at the amount the admin chooses, and the request's status becomes `approved`. The reply shows both results, since the approved request object carries an extra `spend_limit` field with the newly written SpendLimit. In the public beta Claude Enterprise Admin API (Enterprise plans, usage credits enabled), that call is the approve endpoint, which requires `write:spend_limits`:

```bash
curl -X POST "https://api.anthropic.com/v1/organizations/spend_limit_increase_requests/slir_01AbCdEfGhIjKlMnOpQrSt/approve" \
-H "x-api-key: $ANTHROPIC_ADMIN_KEY" \
-H "content-type: application/json" \
-d '{"amount": "75000"}'
```